**Briefing: Runs, Goals and Swarms in the MCPJam Connector**

*What the connector is.* MCPJam is a Claude marketplace listing for people who want to test and improve MCP (Model Context Protocol) servers. Once added to Claude, it ties Claude to the user's MCPJam projects, where Claude can manage evaluation suites and investigate test results.

*Evaluation runs.* An evaluation run is an execution of tests that Claude can launch through the connector. Four of the connector's tools carry `eval_run` in their names: `compare_eval_run`, `backtest_eval_run`, `backtest_eval_run_judge` and `cancel_eval_run`. When a run shows failures, results and traces are the material that Claude uses to examine them.

*Goals, swarms and personas.* Beyond evaluation runs, the connector has tools for other MCPJam objects. Goals are served by `create_goal`, `archive_goal` and `cancel_goal_run`. Swarms have `create_swarm` and `archive_swarm`, and personas have `create_persona`.

*Insights.* Two tools cancel insights, `cancel_swarm_run_insights` for a swarm run and `cancel_study_insights` for a study.

*Choosing the right cancel tool.* Cancellation in the MCPJam connector is specific to the object. An evaluation run pairs with `cancel_eval_run` and a goal run with `cancel_goal_run`, so the two kinds of run have separate tools.

*Cost.* Evaluation runs draw on the MCPJam credits of the user's organization or on the provider keys that the organization has configured.